# Lab session: wire up and inspect a refusal fallback with the Claude TypeScript SDK

**Goal.** Send a Claude Fable 5.2 request that names a fallback model, meaning a model the Claude API switches to after a policy decline, and print what happened.

**Part A: send.** `fallbacks` is a beta parameter, so use the beta namespace and declare the beta.

```typescript
import Anthropic from "@anthropic-ai/sdk";

const client = new Anthropic();
const response = await client.beta.messages.create({
  model: "claude-fable-5-2",
  max_tokens: 16000,
  betas: ["server-side-fallback-2026-07-01"],
  fallbacks: [{ model: "claude-opus-4-8" }],
  messages: [{ role: "user", content: "Outline a short story." }],
});
```

**Part B: inspect.**

```typescript
for (const block of response.content) {
  if (block.type === "fallback") {
    console.log(`from ${block.from.model} to ${block.to.model}`);
  }
}

const fallbackRan = (response.usage.iterations ?? []).some(
  (entry) => entry.type === "fallback_message",
);
if (fallbackRan && response.stop_reason !== "refusal") {
  console.log(`Served by ${response.model}`);
}
```

After the type check narrows the block, `from.model` is the model that declined and `to.model` is the one that continued. The last condition tests `stop_reason` because a fallback model can itself refuse, in which case it served nothing.

**Part C: vary the configuration.** Predict each result first.

1. Keep the array and change the beta to `server-side-fallback-2026-06-01`. This pairing is valid, since the array form accepts both dated values.
2. Write `fallbacks: "default"`. The scalar form needs `server-side-fallback-2026-07-01`, so restore that beta.
3. Put some other date after `server-side-fallback-`. The API answers with a 400 error.